# Design note: limiting a Claude Code cloud session that uses your computer

**Context.** On Pro, Max, Ultra, and Team plans, a Claude Code cloud session that you start yourself outside a project can use a folder on your computer through Claude Desktop. This note covers what to settle before allowing that.

**The folder is a starting point, not a boundary.** Commands begin in the chosen folder, yet Claude can reach files outside it.

**The permission mode decides how often Claude asks.** In auto mode, Claude runs commands and edits files without asking first. Plan mode is not a complete guard either: on macOS or Linux, Claude can also run commands without asking in plan mode. Outside Projects, the mode comes from the mode dropdown, which works at creation and during the run. Claude Code also keeps the mode across two interruptions: reopening a session whose Anthropic-hosted environment expired, and messaging a session that a self-hosted runner released while idle. A session left in auto mode resumes in auto mode.

**Limits belong on the computer.**

| Control | macOS or Linux | Windows |
| - | - | - |
| Deny rules in `~/.claude/settings.json` | Add them | Add them |
| Sandbox for shell commands | Turn it on | Commands run without a sandbox |

**Two effects outlast the connection.** A connected session can't be shared, and it opens only on trusted devices, which means a browser or Desktop app that isn't trusted yet can prompt another sign-in. Both restrictions remain after you disconnect the computer.

**Decision.** Add the deny rules, enable the sandbox on macOS or Linux, and check the mode dropdown before selecting **Allow**. Leave a session unconnected if teammates will need a shared view of it.